**Questions and answers on the reg-gap-analysis skill**

**What is it for?**
It belongs to the privacy-legal plugin in Anthropic's claude-for-legal GitHub repository and compares a new or changed regulation with a team's existing privacy policy and practice. Its outputs are a list of gaps and a plan to remediate them, with owners and dates. Typical occasions are a new state privacy law, new guidance from the ICO (Information Commissioner's Office) or regulations finalized by the CPPA (California Privacy Protection Agency).

**How is a regulation broken down?**
Every substantive requirement becomes a discrete, numbered item that carries its citation and a category.

**What do the categories mean?**

| Category | Covers |
|---|---|
| Notice | What users have to be told |
| Rights | What users can ask for (adjacent to data subject access requests) |
| Security | Technical/organizational measures |
| Vendor | What has to flow down to processors |
| Consent | Opt-in/opt-out mechanics |
| Governance | Data protection officer (DPO), impact assessments, record-keeping |

**Does the skill check where its citations come from?**
It instructs Claude to run a pre-flight check before the remediation plan goes out, to see whether a legal research connector can be reached in the session. Westlaw, an EUR-Lex or regulator-site connector, and any firm-configured research MCP (Model Context Protocol) connector all count.

**What if no connector is available?**
When none is configured or none returns results, Claude is to say so in the reviewer note's **Sources:** line and not in a separate banner. The `[model knowledge — verify]` tag stays inline on each citation concerned. The skill's example wording for that line also warns that article/section pinpoints, new state-law effective dates and enforcement-begins dates are the highest-fabrication items and should be spot-checked first.